# Decision guide: which control limits a Managed Agents web tool

Claude Managed Agents (beta) offers several controls for `web_fetch`, which opens URLs, and `web_search`, which returns search results. The baseline is the same for every type of environment: set `allowed_domains`, the per-tool allowlist, on both tools.

**If the goal is to limit where data can be sent,** use `allowed_domains` on `web_fetch` and include only the sites the agent needs. A URL the agent fetches can carry data to the site it points to, which makes this list a security control.

**If the goal is accurate results,** use `allowed_domains` on `web_search` and name the sites you trust. Results contain text from pages, so the list also determines whose text reaches the agent.

**If the goal is to keep a query away from the search provider,** the `web_search` allowlist is the wrong control. It filters results and does not stop the query from reaching the provider.

**If the goal is to keep certain content away from the agent,** do not depend on `blocked_domains`. That list blocks the hosts it names and their subdomains, and nothing more. Web archives, caches, mirrors and related domains you left out can deliver the same content. An allowlist of trusted hosts is the option to use for security.

**If an administrator should set the rule,** use the **Capabilities** page of the Claude Console (https://platform.claude.com/settings/capabilities), where either tool can be turned off or have its domains restricted. These settings apply inside Managed Agents sessions too. Calls to a disabled tool give the agent an error result, and the session goes on. Domain restrictions add to a tool's own lists: a result or URL has to pass both.